**One-to-one DMs in Claude Tag**

A one-to-one Slack DM with Claude in Claude Tag runs on your own claude.ai account and uses your own connectors, meaning the tools you have connected to that account. It doesn't run on the organization's account. That makes the DM the place for personal tasks, for example:

```text
Pull my afternoon meetings from my calendar and draft a one-line prep note for each.
```

No `@Claude` mention is needed, since every message in the DM reaches Claude.